Replies that stop early, or contain no text at all, can show up once Messages API traffic moves from Claude Haiku 4.5 to Claude Haiku 5.5. A given number of tokens holds less text on the newer model, and its thinking is charged against the same ceiling as its answer. Such a response can report `stop_reason: "max_tokens"`. Choosing a lower effort level reduces the thinking. The other option is raising the ceiling itself, which is the request's `max_tokens` value.